**Thinking titles missing on non-streaming Claude API calls**

*Set `display` to `"titles"` in `thinking`. Non-streaming call. No titles. Why?*

Thinking titles, a beta feature that shows what Claude is working on, are delivered only to streaming requests. A non-streaming call to the Claude API with `display` set to `"titles"` will not get them, so switch the request to streaming.

Streaming does not promise a title for each block either. Some thinking blocks come without one, so write your display code to treat the title as optional and to handle a block that has none.